The roadmap of a procurement startup has two items for the same quarter: an autonomous assistant that negotiates supplier quotes over several days, and a new safeguards offering for enterprise buyers. The architect plans to put both in one workspace.

That plan conflicts with how Claude Platform treats the two features. The assistant is built on Claude Managed Agents, and the offering is Enterprise Frontier Safeguards (EFS). A workspace with EFS turned on refuses some features, and new Claude Managed Agents sessions are one example.

Starting the sessions early doesn't get around the restriction. If the team opens negotiation sessions first and then turns on EFS for that existing workspace, those sessions stop accepting new messages. The architect should therefore treat Managed Agents sessions as unavailable in the EFS workspace, and check the other features that the product uses against what such a workspace refuses before switching it on.